`model`, `system` and `tools` are top-level fields when an agent is defined through the Claude Managed Agents API, and so are the agent's other fields, such as `name`, `skills` and `metadata`. The API is described as flat because no `agent:{}` sub-object encloses them. A body for `POST /v1/agents` therefore lists the fields directly:

```json
{
  "name": "Release helper",
  "model": "claude-opus-5-6",
  "system": "You draft release summaries."
}
```